**List Telemetry Destinations on Claude Platform on AWS**

List Telemetry Destinations on Claude Platform on AWS uses the regional host `aws-external-anthropic.$AWS_REGION.api.aws` with the path `/v1/organizations/telemetry_destinations`. The curl request is signed with SigV4 through `--aws-sigv4`, passes the AWS access key pair through `--user`, and sends the session token in `x-amz-security-token`. It also carries the `anthropic-workspace-id` header.

```bash
curl https://aws-external-anthropic.$AWS_REGION.api.aws/v1/organizations/telemetry_destinations \
    -H 'anthropic-version: 2026-10-21' \
    --aws-sigv4 "aws:amz:$AWS_REGION:aws-external-anthropic" \
    --user "$AWS_ACCESS_KEY_ID:$AWS_SECRET_ACCESS_KEY" \
    -H "x-amz-security-token: $AWS_SESSION_TOKEN" \
    -H "anthropic-workspace-id: $ANTHROPIC_AWS_WORKSPACE_ID"
```